**Glossary: Claude-Powered Features on Panorama's Educational Platform**

Panorama is an education company whose AI tools for K-12 educators run on Claude in Amazon Bedrock. The terms below follow Anthropic's case study of the company.

**Unified student profile.** Panorama integrates data from multiple disconnected school systems into a unified profile of each student. The data is handled with secure processing that protects sensitive student information.

**Solara.** This is Panorama's purpose-built generative AI tool. Claude powers it, and it processes student data while maintaining privacy compliance.

**Dynamic data summaries.** This capability generates personalized insights from multiple educational data sources.

**Pattern recognition.** This capability identifies trends and connections across datasets, with the purpose of developing targeted interventions.

**Strategic recommendations.** Educators who are developing personalized support plans receive AI-driven guidance through this capability.

Solara, dynamic data summaries, pattern recognition and strategic recommendations are the four Claude-powered capabilities that the case study lists. The unified profile is the integrated view of a student, drawn from district systems.

**A note on privacy.** The attention to privacy in these definitions reflects a limit that shaped Panorama's choice of model. John Kennedy, formerly founder and CEO of Mesa (acquired by Panorama in 2023), says that standard AI tools, the kind that improve by learning from user interactions, simply cannot be used with sensitive student data because of privacy concerns. For that reason, the case study describes security as critical to the selection.